**Decision guide: is Verisk Underwriting Intelligence a fit for your team?**

An insurance team browsing plugins in the Claude marketplace can check Verisk Underwriting Intelligence against three questions.

**Does your role match the intended audience?** The plugin's listing says that it is designed for insurance professionals. Underwriters, actuaries and product teams are the groups it names directly. Someone in a different insurance role is still within the stated audience, since the listing also covers other insurance professionals.

**Are you an authorized customer?** This is the condition that the listing attaches to access. It describes the plugin as delivering Verisk material into Claude "for authorized customers," so matching the audience is not enough to meet the stated terms.

**Is the material you need included?** The plugin brings select Verisk underwriting content, insights, workflows and functionality into a conversation with Claude. Because the coverage is a selection, a team should not assume that everything Verisk provides is reachable this way. One concrete thing to review is the list of five tools that the listing publishes:

- `iso_premium_audit_advisory_get`
- `iso_visualizer_skill_include`
- `iso_losscost_indications_get`
- `iso_losscost_experienceindex_get`
- `iso_losscost_activity_get`

A team that fits the audience, holds authorization and finds the selection relevant can use the "Add to Claude" link on the Verisk Underwriting Intelligence page.